**An analogy: the field notebook and the Claude memory tool**

A surveyor who works one site for months does not hold every measurement in mind. She writes findings in a notebook, glances at it each morning, and turns to a particular page only when the day's work calls for it. The memory tool, an Anthropic-provided tool for Claude 4 and later models, gives an agent a similar notebook: a directory of memory files.

*The notebook outlasts the day.* Without saved memory, what an agent learned in one conversation is lost when the next one begins. Memory files persist between sessions, so knowledge accumulates over time, and none of it has to stay permanently in the context window.

*The morning glance is a habit.* Once the tool is enabled, Claude 4 and later models check the memory directory automatically before starting a task, with no instruction needed. During the work they save what they learn in files under `/memories`, and in later conversations they read those files to resume.

*Pages are opened when needed.* Recording knowledge in files and reading it back on demand is a context engineering pattern called just-in-time context retrieval. The alternative is to load all relevant information up front, which can overwhelm the context window in a long-running session. On-demand reading keeps the active context on the current task.

Three kinds of work suit such a notebook: carrying project context across multiple agent sessions, applying lessons from past interactions, decisions, and feedback to new tasks, and growing a knowledge base over time.

The analogy fails at one point. The surveyor holds her own notebook, whereas Claude only asks for file operations, and the developer's application carries them out on storage that it controls.